A sandbox in the NVIDIA OpenShell demo of anthropics/claude-quickstarts belongs to its Claude Managed Agents session and not to the work item that triggered it. When the worker exits, `on-work.sh` stops the sandbox, which kills every process inside while keeping `/workspace` and `/tmp`. Sending the session another message produces a new work item that restarts the same sandbox with a new token. According to the README, creating or restarting one took under a second in testing.